Enforcement of **Policy for new workspaces**, the organization-wide policy in Enterprise Frontier Safeguards (EFS, beta on Claude Platform), happens when a workspace request arrives. Anthropic refuses a request to create a workspace that breaks the policy, and it also refuses a request to change a workspace in a way that breaks it. Setting the policy does nothing by itself to workspaces that already exist, which keep their current settings.